**Setting up a first Rust project for the Claude API**

The Anthropic Rust SDK is the library that Rust applications use to call the Claude API. Its calls are async, and each request and each response is represented by a Rust type. The SDK is in beta: until version 1.0 arrives, a minor release may contain breaking changes, so an upgrade between minor versions deserves a rebuild and a test run.

Before starting, confirm that the toolchain is Rust 1.94.1 or newer. Then add two dependencies, the SDK itself and the Tokio async runtime:

```bash
cargo add anthropic
cargo add tokio --features macros,rt-multi-thread
```

A complete program needs only a client, a set of parameters and one awaited call:

```rust
use anthropic::{
    Client,
    types::messages::{MessageCreateParams, MessageParam, Model},
};

#[tokio::main]
async fn main() -> anthropic::Result<()> {
    let client = Client::from_env()?;

    let params = MessageCreateParams::builder()
        .model(Model::ClaudeOpus5_6)
        .max_tokens(1024)
        .messages([MessageParam::user("Hello, Claude")])
        .build();
    let message = client.messages().create(params).await?;
    println!("{}", message.text());
    Ok(())
}
```

The imports come from two places. `Client` sits at the root of the `anthropic` crate, while `MessageCreateParams`, `MessageParam` and `Model` live in `anthropic::types::messages`. `Client::from_env()?` produces the client, the builder assembles the request, and `client.messages().create(params).await?` sends it. Because `main` returns `anthropic::Result<()>`, the `?` operator can pass SDK errors straight out of the function. The last step, `message.text()`, gives back the text of the reply.